**When an empty commit history is normal**

A wait of 20-30 minutes with no commits is expected, and only past 30+ minutes is it time to look for errors in the CloudWatch logs. The delay comes from the agent accumulating many files before committing anything; afterwards, pushing is done by the post-commit hook and the background push loop. This guidance is from the onboarding guide of Anthropic's archived riv2025-long-horizon-coding-agent-demo repository, the Long-Horizon Coding Agent Demo, whose tech stack names `us.anthropic.claude-opus-4-6-v1` as the AI model.